A customer base of 5,000 and a staff of 250 are the size figures that Anthropic's customer case study gives for a North American legal technology company that builds its contract agents on Claude. According to the case study, the pace of growth picked up once the features powered by Claude were released. The company is Spellbook, whose agents draft and review contracts inside Microsoft Word.